`granted_via` in a List Connector RBAC Roles entry (Claude Connectors API, beta, Claude Enterprise only) tells where a role's grant exists. It is `connector` when the role has a tool-access grant on this connector or on one of its tools. It is `all_connectors` when only the role's grant on all connectors gives access. It is null when `permission` is `blocked` or `unknown`. The field does not say which grant set the permission level.